**What does a citation look like on the wire in a streamed Claude response, and how do I match it to its text?**

Match on the event's `index`. In a streaming Messages API response with citations enabled, a citation arrives in a `content_block_delta` event whose delta type is `citations_delta`, with the details under `citation`. It shares its `index` with the `text_delta` events for that block and falls between the block's start and stop events. Abbreviated:

```sse
event: content_block_start
data: {"type": "content_block_start", "index": 0, ...}

event: content_block_delta
data: {"type": "content_block_delta", "index": 0,
       "delta": {"type": "text_delta", "text": "According to..."}}

event: content_block_delta
data: {"type": "content_block_delta", "index": 0,
       "delta": {"type": "citations_delta",
                 "citation": {"type": "char_location", "cited_text": "...", "document_index": 0, ...}}}

event: content_block_stop
data: {"type": "content_block_stop", "index": 0}
```

The outer `index` identifies the response block, while `document_index` identifies the cited document.